**Memory limit for a thread's open scripts: what counts and what happens past it**

One memory limit covers all the open scripts of a thread in a Claude Managed Agents session with async tools (beta). Three things count toward it: each script, its data, and its open calls. The limit isn't fixed, and it can be lower while other threads or sessions use a lot of memory. Once the total passes it, the server ends one or more scripts, closes their open calls, and the agent gets an error. The script that ends might not be the one that passed the limit.